Suppose the seventh page request in a Compliance API export times out. Nothing has moved on Anthropic's side, and the same holds for a 5xx response or a network error. The client sends that request again with the cursor it already had. Once the page arrives and has been saved, the client may switch to the following cursor. Values from successfully returned pages stay valid for such reuse, apart from `page` tokens on the local session endpoints after longer pauses.